**Checking on a running dream in the Claude API**

Dreams, the Claude API's jobs that reorganize a memory store, run asynchronously, so a client polls to learn how one is doing. To see the current status, find out which memory store holds the output, or read how many tokens were used, send a GET request with the dream's ID to `/v1/dreams/{dream_id}`. This operation is named Get a Dream. As with the rest of the research-preview Dreams API, its response shape may change without a deprecation period.